Customers on Team and Enterprise plans, using Anthropic's first-party service, could as of August 28, 2026 tag @Claude in a Slack thread the way they would a colleague and have it post results back in that thread. The offering had public beta status on that date, according to Anthropic. Its name is Claude Tag.